Ravi's connector to a billing service saved without complaint, yet every request through it is refused. It uses the OAuth 2.0 client credentials type, and its client secret is a secret reference: an id on claude.ai whose value sits with Claude Code's self-hosted Agent Proxy. He had also filled in a resource.

That combination explains the symptom. When the client secret or private key of an OAuth 2.0 client credentials credential is a reference, two limits apply. With additional headers, the claude.ai form won't save the credential at all. With a resource or additional parameters, the form does save it, but each request that uses it is refused.

To use a reference for this credential, Ravi has to leave out the resource, additional parameters and additional headers. A successful save alone doesn't show that it works, so he tests it from a session.